**How do I tell a blocked Claude Tag session from one that's just busy?**

Look for a reply first. When Claude Tag, Claude's presence in your Slack channels, hits a wall on a task, it usually says so in a reply in the thread instead of going silent. A short quiet stretch is normal, since Claude tracks longer tasks on a checklist that it edits in place and Slack sends no notifications for edits. The warning sign is duration: if the thread stays silent well past the time that the task should need, treat it as a stuck session. The troubleshooting topic for that case is "Claude reacted or started thinking, then never replied."